A Skill that no request has called for contributes just its name and description to Claude's context window. Once a request triggers it, the `SKILL.md` instructions are added, and any bundled files follow later if the work requires them. Loading in these three stages, from startup metadata to as-needed files, keeps the window limited to relevant content throughout a conversation. Agent Skills on Claude Platform call this approach progressive disclosure.